**Q: So when StockPilot's main agent delegates a forecast, it pastes the 90 days of sales history into the handoff, right?**

That's what the skill says not to do. The `forecasting` skill in Anthropic's StockPilot workshop tells the main agent to delegate to the `forecaster` callable agent and send it just the SKU, the product flags and the horizon, "**not the history rows**". The forecaster has Bash access to the same `/mnt/user/data/` directory, so it computes over the full history itself in its own context. Keeping the 90 rows in the forecaster's context and out of the main agent's is, in the skill's words, "the point" of delegating.